**I'm moving my Managed Agents script over to Claude Platform on AWS. I assume I keep my `Authorization: Bearer $ANTHROPIC_API_KEY` header and only swap the hostname, right?**

No, the authentication changes too. On Claude Platform on AWS, a Create Session request (the beta POST `/v1/sessions` call that starts a Claude Managed Agents session) is authenticated with AWS SigV4 request signing, which takes the place of the bearer header with your Anthropic API key. In curl, remove the `Authorization` line and add these two options:

```bash
--aws-sigv4 "aws:amz:$AWS_REGION:aws-external-anthropic" \
--user "$AWS_ACCESS_KEY_ID:$AWS_SECRET_ACCESS_KEY"
```

The first option turns on SigV4 signing for your region, and the second supplies your AWS access key ID and secret access key, joined by a colon. Anthropic's example also sends the `x-amz-security-token` and `anthropic-workspace-id` headers.